**Decision guide: which Claude Developer Console feature answers your question?**

The Developer Console for the Claude API added tools during 2024 for monitoring usage, organizing projects, and improving prompts. Find the question closest to yours.

**"Which API key accounts for most of our bill?"** Open the Usage and Cost tabs. Available since June 27, 2024, they show API usage and billing split by API key, by token count, and by dollar amount.

**"What rate limits apply to us right now?"** The Rate Limits tab, introduced that same day, lists your current API rate limits.

**"Can each project have its own limits?"** That calls for Workspaces, launched September 10, 2024. Where the Rate Limits tab is for viewing limits, Workspaces let you set custom rate or spend limits. They also support tracking usage per project, grouping API keys, and assigning user roles to control access.

**"I know the task but have no prompt yet."** Try the prompt generator, released May 10, 2024. You steer Claude, and it generates a high-quality prompt suited to the task you have in mind.

**"I have a prompt and nothing to test it on."** Let Claude create test cases automatically, a Console capability dating from July 9, 2024.

**"Two prompts look equally good."** Output comparison mode, part of the same July 9, 2024 release, shows what different prompts produce next to each other.